When usage counts appear not to go out as expected, a log of each telemetry hook's decision can be switched on. Every hook run then appends a single line describing what it decided to a file called `telemetry-debug.log`, kept in the plugin's data folder. For the Code Modernization plugin for Claude Code, the setting that enables this log is `CODE_MODERNIZATION_TELEMETRY_DEBUG=1`.